**Skip thinking temporarily?**

*I usually want thinking on in Claude Code, but for a quick question it's overkill. I remember some short thing you could type in the prompt to switch it off for the moment. What was it?*

You're remembering `/t`. Claude Code 1.0.115, released September 16, 2025, let users type `/t` in a prompt to temporarily disable thinking mode. The effect was temporary by design, which fit the quick-question case you describe. A different control came two weeks later: Claude Code 2.0.0 (September 29, 2025) introduced Tab to toggle thinking, and that toggle was sticky across sessions rather than temporary.